The `anthropic-user-profile-id` header should not be set on every read just because a key is able to use it. On Claude Platform, some Enterprise Admin API keys in some organizations can read user-profile messages through the Safety Cases API (beta). When such a key fetches a flagged message that has no user profile, the header has to be left out. A read that includes an ID for that message returns a 404 error.